**Q: We entered a Google OAuth client secret in the Enterprise Admin Console so developers can sign in to Google from within Claude Code. Does the terminal send that secret anywhere?**

Yes, to Google. When a developer uses in-app Google sign-in under your Enterprise Admin Console connection, Claude Code in the terminal contacts Google at `oauth2.googleapis.com` and sends:

- the authorization code of that Google sign-in
- the tokens of that Google sign-in
- your **Google OAuth client secret**

This happens in addition to the exchanges with Anthropic for the organization sign-in and settings, which use `platform.claude.com` for the sign-in's own tokens and `api.anthropic.com` for the settings download.